**I want Claude Tag to call an internal service that takes an API key. I assume I allowlist the domain first and then add the key?**

Skip the first step. When a service needs a key or password, add a credential to the Claude Tag Bundle instead. A request that a credential matches doesn't need a domain entry at all.

Domain entries, the Bundle's allow and block rules for hosts, fit three other jobs:

- letting Claude call a service that works without any credential, such as a status API
- stopping Claude's requests to a particular host
- auditing which hosts a Bundle allows or blocks

You can manage them with the Claude Tag API, which is in beta and available only to Claude Enterprise organizations.